The office manager at a small firm keeps track of the tools its lawyers use with Claude. Community authors publish new legal skills and revise old ones, and she has no time to look through each registry herself.

Legal Builder Hub, a Claude marketplace plugin, includes registry-sync for this job. It performs a periodic check of watched registries, the registries set in the user's hub profile, looking for both new and updated skills. It then posts notifications according to the user's update preferences. There are two ways it starts: it can run on a schedule, or she can trigger it herself by saying "sync registries" or "anything new" when she wants a check right away.